**Is the mock SSO provider in self-hosted Claude Managed Agents safe with real data?**

*It's all running on my own machine, so I assumed only I could sign in. Fine to load real work into it?*

No, keep it to throwaway data. The mock sign-in provider, which the release ships so you can try the console on the Docker Compose stack, hands an administrator's token to whoever reaches it. That group can be larger than you expect in two cases.

On Docker Desktop, the sandbox containers, where agent tools run, are able to reach the provider. With some Docker Engine releases before 28.3.3, other machines on your network can reach it too. The Compose stack as a whole is for development. For production, Anthropic recommends the release's two Helm charts.